Luca is writing a dashboard for a translation agency. When a project manager clicks "done" on an agent's subtask, his code puts the thread away and then plans a second request to fetch its timing and token totals for the report.

The first response already carries them. A successful call to Archive Session Thread, `POST /v1/sessions/{session_id}/threads/{thread_id}/archive` in the Claude API's Managed Agents beta, returns HTTP 200 with the full thread object, marked `"type": "session_thread"`. Its fields are `id`, `agent`, `archived_at`, `created_at`, `parent_thread_id`, `session_id`, `stats`, `status`, `updated_at`, `usage` and `workflow_run_id`.

Luca reads timing from `stats` and tokens from `usage`. He handles nulls too: `stats` is null until the thread's first status transition, `usage` is null until its first idle transition, and `parent_thread_id` is null for a session's primary thread. For archived threads, `stats.duration_seconds` is frozen at the final update.